**Support conversation: a refused approval at a company with shared Claude organizations**

*Context: a developer is building Linked billing (beta, Claude API), where a customer approves the developer's OAuth app once so that the customer's Claude organization pays for requests.*

**Developer:** Our customer's marketing team linked without trouble. Their sales team tried today, and the approval was refused with `user_profile_already_linked`.

**Engineer:** Did you give each team its own user profile, meaning the record in your organization that stands for a customer?

**Developer:** Yes, one per team.

**Engineer:** Then sales selected an organization that's already linked to another of your profiles, which here is probably marketing's. Within one app the pairing is one to one: an organization links to a single profile, and a profile to a single organization.

**Developer:** We never chose the organization for them.

**Engineer:** You don't. The person who approves selects it. That's the reason to ask a customer how their teams use organizations, and to settle the mapping, before your first link. Teams in a shared organization use one profile together. Teams with separate organizations get one profile for each organization.

**Developer:** Does sales need a second approval for the shared organization?

**Engineer:** The approval happens once. It created the connection between that organization and marketing's profile, which you saved, so use that profile for both teams.

**Developer:** For the next customer we have an older profile. Can we link it?

**Engineer:** Yes, unless it's archived. Linking leaves its ID and usage history as they are. Two cases change which profile you create: having a profile for each person, and reselling API access. Check whether either applies to you first.